**If we leave Claude Opus 4.7 for something in the current lineup, which choice would raise our per-token rate? And do any keep the same effort default?**

Both questions point to Claude Fable 5.2. Claude Opus 4.7 costs $5 / $25 per million input / output tokens, and Claude Fable 5.2 at $8 / $40 is the only current-lineup model with a higher base price than that. It is also the only one whose effort parameter defaults to `high` on the Claude API, as Claude Opus 4.7's does. Claude Opus 5.6, Claude Sonnet 5.6 and Claude Haiku 5.5 default to `medium`.

Claude Fable 5.2 has adaptive thinking that is always on, a reliable knowledge cutoff of June 2026, a 1M-token context window and a 128K-token max output on the synchronous Messages API.